With a homepage at `https://www.example.com`, a redirect URI on `example.com` or `auth.example.com` passes when you publish a Linked billing app in the Claude Platform OAuth beta, and so does one on `localhost`, `127.0.0.1`, or `[::1]`. One on an unrelated domain passes only if your organization's previously proven domains cover the homepage and all non-local redirect URIs. Correct redirect URIs aren't enough, because publishing stays blocked until you've set up client authentication.